A postdoc drafting a grant wants to cite a validation of her design screen and needs to state its limits honestly. The PD-L1 back-test for Binder Gauntlet (`binder-gauntlet/backtests.md` in Anthropic's life-sciences repository) lists caveats that travel with its numbers. The numbers are small: nine binders in four formats, thirteen negatives, and no error bars. The negatives are presumed, not assayed. Each antibody's variable region (Fv) was built as a single chain in two orientations, and those two count as one observation. The single-chain Fv constructs are the guide's own and are not a marketed format. KN035, the single-domain antibody tested, is the camelid-framework domain in PDB 5JDS, and the domain in marketed envafolimab may differ from it.